**I'd like to keep the built-in tools on my session but shut off the two web ones. What goes in the update?**

Put the built-in toolset entry, `agent_toolset_20260401`, in the `tools` array and disable the web tools by name. For Claude Managed Agents (beta) with the Python SDK:

```python
client.beta.sessions.update(
    session.id,
    agent={
        "tools": [
            {
                "type": "agent_toolset_20260401",
                "default_config": {"permission_policy": {"type": "auto"}},
                "configs": [
                    {"name": "web_fetch", "enabled": False},
                    {"name": "web_search", "enabled": False},
                ],
            },
        ],
    },
)
```

The `default_config` block sets the default permission policy to `auto`. The two `configs` items turn off web fetch and web search. Because `tools` is replaced wholesale, list any MCP toolsets or custom tools you still want next to this entry, and send the update while the session is `idle`.